**Q: I came across "DuckDB Skills" while browsing plugins for Claude Code. Did Anthropic build that one?**

No, the maker named on its listing is the DuckDB Foundation. DuckDB Skills appears in the Claude plugin marketplace on claude.com, at https://claude.com/marketplace/plugins/duckdb-skills, and that page credits it as "Made by DuckDB Foundation". The plugin is built for Claude Code, and what it adds is a set of skills that run on DuckDB. The listing sums this up in the phrase "DuckDB-powered skills for Claude Code". If you want to check what the plugin contains before installing it, the same marketplace page has a "View source" link to the plugin's source.